**Why an incremental plugin inventory is not enough**

Processing only recently changed plugins seems efficient for a nightly security job, yet it leaves gaps in a Claude Enterprise organization. Some changes never move `updated_at`. Removals caused by a Git synchronization or an account deletion are silent, so absence from the complete list is the only sign of them. The job should walk the whole inventory each night and read `reach` and `content_scan` for each entry, paging the Plugins API call `GET /v1/organizations/plugins?limit=100` until `next_page` comes back `null`.